**`bypassPermissions` and the non-root requirement**

`bypassPermissions` requires a non-root user, according to the onboarding guide of Anthropic's archived Long-Horizon Coding Agent Demo. The guide explains that the Claude Code CLI refuses the `--dangerously-skip-permissions` flag when it is running as root. To satisfy this, the demo's Dockerfile creates a non-root user named `agent` with UID 1000. Developers are told not to change the Dockerfile line that selects it:

```dockerfile
USER agent
```